A freelance developer named Tomasz has agreed to add live video classes to a yoga studio's website. Before he quotes a start date, he wants to know what he must have in hand and what the studio's customers need on their side.

The Zoom plugin for Claude lists three prerequisites for the Zoom Meeting SDK for Web, the kit that embeds Zoom meetings in web applications. First, Tomasz needs Meeting SDK credentials from the Zoom Marketplace at marketplace.zoom.us, and sign-in is required there. Second, he needs an SDK Key and Secret. Third, the meeting needs a modern browser, and the browsers named are Chrome, Firefox, Safari and Edge. Tomasz signs in to the Marketplace to get the credentials, and he tells the studio which four browsers are listed.